Telling a missing resource apart from other failures used to force a Model Context Protocol (MCP) client to check for all the error codes that different SDKs emitted, since no single value worked across implementations. Detection was unreliable as a result. That inconsistency among SDK error codes was the motivation for standardizing on JSON-RPC `-32602` (Invalid Params), and the MCP proposal written to fix it was SEP-2164, dated 2026-01-28.